Three paragraphs of instructions about "working efficiently" sit in a draft prompt for a library-catalog maintenance agent. Its author wants Claude Fable 5.1 to stop reading source files one by one in the coding loop when several could be read together.

One sentence is enough for this. The tool-call batching nudge for Claude Fable 5.1 has two parts: the model first lists its needs privately, then asks in a single response for everything that has no dependency on another result.

```text
First privately list what you need next; then request every item that doesn't depend on another's result in this one response.
```

The wording covers only independent items, so a call that needs an earlier result can still wait. Place the sentence at the end of the current request. In a loop, send it after each set of tool results as a turn-scoped system message (beta header `mid-conversation-system-clear-at-2026-08-21`).